**Two repos whose names differ only in capitalization: will my checkout hook overwrite one with the other?**

*I run a Claude Code self-hosted environment with my own `checkout` hook. One session lists both `acme/api` and `Acme/API`. Do they land in the same directory?*

They don't. The `checkout` lifecycle hook, a script the runner executes in place of its built-in clone, gets its target in `CLAUDE_RUNNER_CHECKOUT_PATH`, and that path ends in a folder named `<repo-owner>-<repo>`. The runner never gives two repositories in one session the same folder, even when only letter case separates them. With `acme/api` listed first and `Acme/API` second, you get `acme-api` and `Acme-API-2`. Leave each working tree at the path the variable holds. Self-hosted environments are in public beta on Team and Enterprise plans.